Each scheduled run over Security posture activities starts with no position in the Compliance API Activity Feed, so `cursor = null` and the first call is `GET /v1/compliance/activities?{query}`. The query is `activity_types[]=org_security_control_attestation_updated & created_at.gte={now - 4 hours} & order=asc & limit=5000`. Activities in `page.data` with an `id` not yet in `stored_ids` are stored and their IDs added. If `page.has_more` is false, the run is finished. If it is true, the run sets `cursor = page.last_id` and repeats the call with `&after_id={cursor}` appended.